**The `onAction` prop**

`onAction` is a prop given to custom React components in the UI state and components system specified for the claude-agent-sdk-demos email agent. Calling it triggers an action. Its first argument is the action name and its second is an object of parameters. In the TypeScript spending chart example, each category button calls a handler that fires `filter_by_category`:

```typescript
const handleCategoryClick = (category: string) => {
  // Trigger action with parameters
  onAction('filter_by_category', { category });
};

<button key={name} onClick={() => handleCategoryClick(name)}>
  {name}: ${data.total}
</button>
```